**Design note: who runs the agent loop**

**Background.** Our product is moving from staff pasting questions into a Claude chat window to a feature built on the Claude Platform. A chat ends after it answers. The application has to send Claude structured requests, give it tools, let it act on real systems, and repeat that for every user we have. This is a different skill from prompting, and an early decision is who operates the agent loop, the cycle in which Claude acts, observes and decides.

**Option A: a hand-written loop.** Our code implements the cycle itself. Writing it this way shows exactly how acting, observing and deciding fit together.

**Option B: the Tool Runner.** The Claude SDK's Tool Runner collapses the hand-written loop. The Claude Academy course Claude Platform 101 deliberately has learners write the loop manually before introducing the Tool Runner, so that they know what it is doing on their behalf. We would follow the same order.

**Option C: a managed agent.** Instead of running a loop ourselves, we let Anthropic run a sandboxed, managed agent. Anthropic runs the loop and reports back through an event stream, and our code consumes that stream. Under this option we write a consumer for events in place of the loop.

**Long-running work.** Some of our tasks will last many turns. Context-management patterns on the Claude Platform keep a long-running agent inside the context window, which is the bound on what Claude can see, and keep it affordable past turn ten. Claude Platform 101 teaches four of these patterns.

**Proposal.** Prototype with Option A, simplify to Option B, and build one managed agent end to end before making the final choice.